Drawing on shared content in the Zoom Meeting SDK is available on Windows only, through `GetAnnotationController()`, which returns `IAnnotationController`. Remote control of shared content has the same restriction and uses `GetMeetingRemoteController()` to reach `IMeetingRemoteController`. UI indicators and status come from `GetMeetingIndicatorController()` (`IMeetingIndicatorController`), while customizing the toolbar or controlling the SDK's UI window comes from `GetUIController()` (`IMeetingUIController`); both are Windows-only too. These pairings appear in the singleton hierarchy guide of the Zoom plugin in anthropics/knowledge-work-plugins.